Context window and maximum output are both larger on Claude Haiku 5.5 than on Claude Haiku 4.5. The context window rises from 200k to 1M tokens, and the most the model can return rises from 64k to 128k tokens. Using the larger limits takes no code change. Cost is the caveat: long prompts are billed at higher prices under long context pricing.